**Q: What happens at the end of the datapack-builder workflow, once the Excel tabs are built?**

The last two stages are review and handoff. The datapack-builder skill, part of the investment-banking plugin in Anthropic's financial-services GitHub repository, turns financial documents into Excel workbooks for investment committees, called data packs. Its workflow closes with Phase 5, Quality Control and Validation, and Phase 6, Final Delivery. Phase 5 is split into five groups of checks: data accuracy, format consistency, structure and completeness, professional presentation, and documentation and assumptions. Phase 6 then covers writing the executive summary and saving the workbook under its final filename.